Kenji manages a proxy that relays traffic to Google Cloud Vertex AI for a game publisher. The producers have asked for Claude in their spreadsheets and slide decks, and he needs to know which URLs the proxy will receive.

With the Claude Office add-ins (Claude for M365), he sets `gateway_api_format: vertex` in the add-in manifest. The gateway then acts as a native Vertex pass-through and must expose two endpoints that differ only in their ending:

```
POST /projects/{project}/locations/{region}/publishers/anthropic/models/{model-id}:rawPredict
POST /projects/{project}/locations/{region}/publishers/anthropic/models/{model-id}:streamRawPredict
```

The path ending in `:rawPredict` sends a message and returns the complete response. The one ending in `:streamRawPredict` sends a message and returns a streaming response. Kenji routes both, since each is a required endpoint for this format.